**Q: I assumed I'd get raw JSON in my `rmcp` tool handler and parse the client's arguments myself. Is that how it works?**

You don't need to parse them by hand. The Rust SDK for the Model Context Protocol provides a `Parameters` wrapper that unwraps the arguments a client sends to a tool, and you destructure it right in the method signature. The method returns `Result<CallToolResult, ErrorData>`. The weather server example's alerts tool begins like this:

```rust
async fn get_alerts(
    &self,
    Parameters(MCPAlertRequest { state }): Parameters<MCPAlertRequest>,
) -> Result<CallToolResult, ErrorData> {
    let state = state.to_uppercase();
    // ...
}
```

`MCPAlertRequest` is an input struct with a `state: String` field that derives `serde::Deserialize` and `JsonSchema`. `Parameters` is imported from `rmcp::handler::server::wrapper`.